Suppose a colleague asks how Claude Code found a race condition. A helpful reply quotes the real prompt, "The test in @tests/scheduler.test.ts is flaky — figure out why," and suggests trying the same phrasing on the colleague's own test. That gives them something to act on immediately. Likewise, someone who is stuck benefits more right then from hearing about one feature, such as plan mode, than from a link to documentation, and can find more depth later. Both habits are recommended in Anthropic's Claude Code champion kit.